**What's the bare `--` for in `claude mcp add`? Looks like a typo.**

It's intentional, and it divides the command into two halves. Take this Claude Code example:

```bash
claude mcp add --scope user rooms -- \
  uvx --from "mcp[cli]==2.4.0" mcp run /path/to/server.py
```

The words ahead of the lone `--` are addressed to Claude Code: `--scope user` sets the scope, and `rooms` is the name that labels the MCP server's tools. The words that follow it, from `uvx` onward, form the command that starts the MCP server. That second half is what Claude Code saves and runs when a session starts, so `--from` is an option of the start command and not of `claude mcp add`.